Ines runs an automation that changes organization settings and manages plugins through Anthropic's Admin API from Python. A call fails with an error that mentions a sandbox and restricted outbound access, and her handler files it under "unrecognized".

The error is `sandbox_egress_restricted`, and the Anthropic Python SDK added it in two steps. Version 2.7.0 (2026-11-09) added it to Admin API write methods. Version 2.11.0 (2026-11-19) added it to Admin API plugin methods. Because her automation uses both kinds of method, Ines should upgrade to 2.11.0 or later and give `sandbox_egress_restricted` its own branch in the handler. A script that calls only the write methods has the error covered from 2.7.0.